`event_deltas[]`, the query parameter that opts a connection in to live previews, works on both stream endpoints of Claude Managed Agents (beta):

```text
GET /v1/sessions/{session_id}/events/stream
GET /v1/sessions/{session_id}/threads/{thread_id}/stream
```

The first is the session-level stream and the second is the session thread stream. Previews for a subagent show up on the thread stream belonging to that subagent.